`oauth.clientId` in an MCP Inspector catalog entry is the OAuth client ID for a static client. Its companion `oauth.clientSecret` is the secret for a confidential client, and the Inspector keeps that value in its secret store (OS keychain, secrets file or memory) rather than in the catalog file. `oauth.scopes` names the scopes to request, written as one string.